The quality team at a construction firm has signed off on a new build of the site-report plugin. It is already uploaded, yet foremen still get the old one. A developer writing the release step in Python wants a single call that switches them over and confirms the result.

With the Claude Enterprise Plugins API, that call is `client.organization.plugins.update` in the Python SDK. It takes the organization-owned plugin's ID and, in `served_version_id`, the version that members should receive. The Enterprise Admin API key needs the `write:plugins` scope.

```python
import anthropic

client = anthropic.Anthropic()

plugin = client.organization.plugins.update(
    "plugin_01Hq3vX8kZcN2mB7pR4tY9wL",
    served_version_id="pluginver_01Jd5sK2nQ8wE4rT6yU1iO3p",
)

print(f"id: {plugin.id}")
print(f"served_version_id: {plugin.served_version_id}")
```

The returned plugin carries the new `served_version_id` along with `served_version_pinned: true`. That pin means later uploads are stored without being served automatically, and it cannot be removed.